**We rotate identifiers fairly often as a habit. Is it fine to give an EFS customer on Bedrock a new user profile every couple of weeks?**

No. With Enterprise Frontier Safeguards (EFS) on Amazon Bedrock, an end customer's user profile, which identifies them to Anthropic, shouldn't change. When a change is unavoidable, don't make more than one in any 30-day period.

A change also costs more than swapping an ID. Each end customer's Bedrock project is linked to their profile, and a linked project can't move to a different profile. To switch, you repeat the whole onboarding for that customer with both a new profile and a new project, including linking them, saving the bucket and key, and turning on EFS.